**Q: We have a non-exclusive license to some video footage, and somebody is reposting it. Since we're a licensee, we can send the DMCA takedown ourselves, can't we?**

Typically not. The takedown skill in the ip-legal plugin, from Anthropic's claude-for-legal repository, notes that non-exclusive licensees typically cannot send takedowns on the licensor's work. The ownership question in its send mode asks whether the sender owns the work outright or holds an exclusive license with takedown authority, and those are the two positions it looks for. The point returns in the skill's good-faith-belief check, where the sender must have confirmed that the work is theirs or that an exclusive license gives them takedown authority. If the sender cannot confirm this, the skill says to pause.